**Connecting a customer's notes to today's conversation**

Yuki develops a pet-supply assistant. She has an agent, a container for it to run in, and a saved set of notes about one customer's dog. She does not yet know how to bring those notes into the conversation that the customer is about to start.

In Claude Managed Agents (public beta), the notes live in a memory store, and a store is attached through the `resources` array when the session is created. With the Anthropic Python SDK, where `client` is an `Anthropic()` client and `agent`, `environment` and `store` already exist:

```python
session = client.beta.sessions.create(
    agent={"type": "agent", "id": agent.id, "version": agent.version},
    environment_id=environment.id,
    resources=[
        {
            "type": "memory_store",
            "memory_store_id": store.id,
            "access": "read_write",
            "instructions": "This customer's pet details. Update them as you learn more.",
        }
    ],
)
```

The entry names the store by ID, sets `read_write` access, and gives Claude guidance for this attachment. The store then appears at `/mnt/memory/{store-name}` in the agent's environment.